**Q: I assumed a Claude Code artifact was just a normal web page, so I had it call our backend with `fetch`. Nothing loads. What did I get wrong?**

An artifact, the page Claude Code publishes to claude.ai, runs under a strict Content Security Policy, so it can't reach your servers. A `fetch`, XHR, or WebSocket call to your API fails, and so does an image hosted on your server. Scripts are blocked unless they come from the six allowed CDN hosts: cdnjs, Tailwind, jQuery, unpkg, Plotly, and selected jsDelivr paths. For fresh data, an artifact can use MCP connector calls. Those go through claude.ai, which makes the network call itself. If your internal tool needs a backend, deploy it on your own infrastructure instead.